Guaranteed control over which geographic regions handle Claude data on Amazon Bedrock (`bedrock-runtime`) comes from only one of the two endpoint types. Global endpoints pick regions dynamically by available capacity, so an application bound by data residency or compliance requirements has to use the other type. When budgeting for it, add 10 percent over global pricing if the model is Claude 4.5 or later and runs outside AWS GovCloud. The endpoints that provide this fixed routing are the regional endpoints, or CRIS.